**Configuration mistakes and the errors they point to**

When Claude Desktop fails its connection test to Claude Platform on AWS, an incomplete **Workspace ID** is the suspect behind HTTP 400. A key that is no longer current, or a **Workspace region** that isn't the workspace's own region, is what to look for after HTTP 401. A misspelled region is what to check when the host can't be found. The workspace's ID and region appear in the AWS Console under **Claude Platform on AWS > Workspaces**.